`BetaClearToolUses20250919Edit` is an edit type for context editing, a beta Claude API feature, in the Anthropic C# SDK. It sits in the `Edits` list of a `BetaContextManagementConfig`, and its `Trigger`, `Keep` and `ClearAtLeast` settings are all optional.

```csharp
Betas = ["context-management-2025-06-27"],
ContextManagement = new BetaContextManagementConfig
{
    Edits = [new BetaClearToolUses20250919Edit
    {
        Trigger = new BetaInputTokensTrigger(30000),
        Keep = new BetaToolUsesKeep(3),
        ClearAtLeast = new BetaInputTokensClearAtLeast(5000)
    }]
},
```

The request goes through `client.Beta.Messages.*`. Do not substitute the flag `compact-2026-01-12`, which is for `BetaCompact20260112Edit`.